Before each version ships, Dmitri opens his project's changelog and finds entries such as "fix edge case in parser". Users cannot do anything with lines like that, so he rewrites them by hand into paragraphs that people will actually read.

This chore matches the Release notes writer, an agent idea from the Agent SDK workshop (anthropics/agent-sdk-workshop). The agent reads the changelog and writes human-readable notes.

In the workshop's mapping, the Release notes writer draws on the `code` and `knowledge` tool categories, and it uses two sub-agents, `summarizer` and `writer`. Dmitri needs nothing beyond what the workshop ships with, as this idea is one of those that work with the existing tool library rather than one that waits on a missing capability.